Apple App Store subscriptions to Claude Pro or Max upgrade by default to a new, separate Team organization. The reason is that Apple doesn't allow third-party cancellation of App Store subscriptions. A subscriber who prefers an in-place upgrade, where the existing organization itself becomes the Team organization, has to cancel the iOS subscription first and then wait for the billing period to end.